`issuer_url` on a Claude federation issuer takes the issuer URL of an Idira Secure Workload Access (SWA) trust domain. Derive it from the trust domain's `jwt.discovery_endpoints.oidc_discovery_url` by cutting `/.well-known/openid-configuration` off the end, and pair it with `discovery` mode for `jwks`. With tenant subdomain `acme` and trust domain `prod.example.com`, the Workload Identity Federation issuer looks like this:

```json
{
  "name": "swa-prod",
  "issuer_url": "https://acme.secretsmgr.cyberark.cloud/api/swa/trust-domains/prod.example.com",
  "jwks": { "type": "discovery" }
}
```